For themes in customer sentiment about a competitor, the place to look is review sites such as G2, Capterra, TrustRadius and Product Hunt. For market positioning and category placement, it is analyst reports from Gartner, Forrester and IDC, and for funding, partnerships and narrative, it is TechCrunch and industry publications. That mapping of third-party, secondary sources comes from the competitive-brief skill in Anthropic's Marketing plugin.